With `inference.credentials.supplier` set to `azure`, a self-hosted Claude Managed Agents server authenticates to your model gateway with a Microsoft Entra ID token issued to the server's own Azure identity. You set up that identity the same way as for Entra ID under the Microsoft Foundry provider. Timing matters if the gateway's app registration requires an app role: assign the role to the identity before you start the server. An assignment made afterward has no effect until the server gets another token.